Treating the event history purely as a list of IDs to skip is not enough for every reconnect in Claude Managed Agents (beta). The history can also contain tool calls that the application has not yet answered. A client rejoining such a session has to send those outstanding answers as well as remove duplicates between history and the live stream. The requirement applies to sessions that use async tools.